**Q: Session share logs in the Compliance API: where do I find what access was granted, and why a share got revoked?**

Those two details live on different activities in the `GET /v1/compliance/activities` feed. The access level granted for a share is in `access_level` on `session_share_created`. The explanation of why a share was revoked is in `reason` on `session_share_revoked`. Both are plain strings, and both are optional and nullable, so a record may omit the field or return `null`. Neither field crosses over: `session_share_revoked` has no `access_level`, `session_share_created` has no `reason`, and `session_share_accessed` has neither. If you want the grant and the revocation side by side, match the two activities on their `share_id` when it is present.